Before a plant-nursery chain's seasonal planning agent starts work, its developer wants to show how large the pasted sales history is. The agent runs on Claude Managed Agents, and a search for a way to measure input there finds nothing.

Nothing turns up because token counting is not available in Managed Agents. Measuring input tokens before sending belongs to the Messages API, at `/v1/messages/count_tokens`. The developer can size the text itself with a separate call on the Claude API, here in the Python SDK with Claude Opus 5.6:

```python
import anthropic

client = anthropic.Anthropic()
sales_history = "Week 1: 40 lavender, 12 maple..."

response = client.messages.count_tokens(
    model="claude-opus-5-6",
    messages=[{"role": "user", "content": sales_history}],
)

print(response.json())
```

The `input_tokens` value estimates that Messages API request. Including server tools such as web search or code execution (any except the advisor tool), or the MCP connector, makes the endpoint return an `invalid_request_error`.